Jonas leads a release team whose agent does most of its work without asking. There are a few actions he doesn't want banned, but he does want a person to confirm them every time they come up.

Ask rules in the Claude Agent SDK cover this middle ground. They come from settings.json, and Claude Code checks them after deny rules and before the permission mode. When an `ask` rule applies, the call falls through to the `canUseTool` callback, the function his app supplies, for confirmation. Because the check comes before the mode, this happens even in `bypassPermissions` mode.

Jonas adds `ask` rules for those actions to settings.json and has `canUseTool` show the prompt to his engineers. A matching deny rule still blocks a call earlier. With sandboxing on, separate conditions determine when a bare `Bash` ask rule applies.